**Collecting rule-driven fields over several rounds without server storage**

Resolving a bug in Azure DevOps can trigger custom rules: a change to "Resolved" requires a Resolution, and a Resolution of "Duplicate" requires a "Duplicate Of" link. An MCP server can gather such fields one question at a time through iterative elicitation, meaning repeated requests for user input, and still store nothing itself. The context gathered so far travels through the client in the `requestState` field. Model Context Protocol SEP-2322, created 2026-02-03 and preserved as the accepted design, demonstrates this with a tool named `update_work_item`.